**Five failures, then 15 seconds of pause**

After five recorded failures with no success in between, the default settings in the Zoom plugin's distributed meeting fallback architecture reference stop calls to the Zoom API for 15,000 ms. The pause starts here:

```ts
recordFailure() {
  this.failures += 1;
  if (this.failures >= this.threshold) {
    this.openUntil = Date.now() + this.coolDownMs;
  }
}
```

Callers check `canCall()`, which returns `Date.now() > this.openUntil`, so it stays false until the cool-down is over. A call to `recordSuccess()` brings `failures` back to 0. All three methods belong to the `CircuitBreaker` class, whose constructor sets `threshold = 5` and `coolDownMs = 15_000`.